**How does an AirOps agent know what steps to take? Is it just a fixed script?**

It isn't fixed. Agents on the AirOps marketing content platform run from "playbooks", which are execution instructions that give them dynamic, adaptive behavior. Claude interprets the playbook, decides which AirOps tools to call, and executes across sections instead of following a rigid sequence. Playbooks belong to the agent runtime that AirOps built on Claude and the Claude Agent SDK. That runtime marked a shift from its earlier workflow builder, where a person had to decide what to do, trigger the workflow and verify the output.